**Remove**, in an identity's row of the **Cloud roles** table, disconnects a Google Cloud identity from Claude Tag. After clicking it, click **Remove role** in the confirmation. Within about a minute Claude stops using the identity, in threads that are already running as well as new ones, and the connection is taken out of its access bundle. One thing outlasts the removal: a Google credential obtained from an earlier token exchange remains valid with Google until it expires.